Tools, resources and prompts, the three core primitives of a Model Context Protocol (MCP) server, each answer a different need. Tools extend Claude's capabilities. Resources supply data for an app's UI or for context. Prompts offer predefined workflows to users. This mapping is a high-level guideline, meant to help in choosing the right approach for an application's specific needs.